A DevOps team's plugin in the Claude directory has grown to include several skills, commands, hooks, an agent, and two MCP servers. Some users say it feels slow, one says it won't load, and the maintainer, Yuki, wants to prune whatever nobody touches.

She opens the published plugin's page in the developer portal at claude.ai/directory/manage and selects the **Usage** tab. The **Components** group shows how often each skill, command, agent, hook, and MCP server is used, which identifies candidates for removal. The **Quality** group addresses the complaints: load errors are broken out by Claude Code version, and each MCP server has its own tool calls, error rate, and latency, so she can compare the two servers.

These figures are computed once a day in UTC, and they are sample numbers while the tab is marked **Preview**.